**Canceling and listing Message Batches with the Claude Java SDK**

The Message Batches API (`POST /v1/messages/batches`) runs Messages API requests asynchronously. After a batch has been submitted, a Java program can stop it or look up which batches exist. Both operations sit on `client.messages().batches()`.

To stop a batch, pass its ID to `cancel`. The call hands back a `MessageBatch`, the same class that `create` and `retrieve` return:

```java
MessageBatch canceled = client.messages().batches().cancel(batch.id());
System.out.println(canceled.processingStatus()); // canceling
```

The object returned by the cancel call reports a processing status of `canceling`, not `ended`. A program that prints the status straight after the call should therefore expect to see `canceling`.

To enumerate batches, call `list()` and then `.autoPager()` on what it returns. The auto-pager can be iterated with `forEach`, as in this line that prints every batch ID:

```java
client.messages().batches().list().autoPager().forEach(b -> System.out.println(b.id()));
```

The two calls complement each other. Since `cancel` needs only an ID, and the listing yields batch objects with an `id()` method, an operator who has lost track of an ID can print the list first and then cancel the batch in question.

The examples above use the standard client path. A batch that depends on a beta feature is handled differently in Java: it goes through `client.beta().messages().batches()` rather than `client.messages().batches()`.